**Worked example: a bug fix with Abo Fles, from analysis to bill**

Suppose a developer has added the Abo Fles plugin from the Claude marketplace and asks for a fix to a bug in a piece of software. This example follows the parts of the plugin that bear on such a task, using the roles its listing gives them.

*Choosing settings.* Software is one of the fields covered by the `abofles` component, along with UI/UX, graphic, video, motion, 3D and social work. For every subagent on the task, `abofles` picks a model from haiku, sonnet, opus and fable, and an effort level between low and max. The listing's summary of the split is "Haiku reads, Sonnet checks, Opus builds".

*Finding the problem.* The `abofles-analyst` agent works on the Analyse side. It looks for bugs, risks and gaps, and it compares options. What the developer gets from it is a ranked set of findings, each with a fix.

*Final check.* In the Fable workflow, `abofles-approver` on the Approve side is the last check before the receipt. It sets the plan against the diff and against the Verify and reviewer replies. Being read-only, it answers with PASS or FAIL and the evidence for that verdict.

*Counting the cost.* The task ends with a receipt in real tokens and dollars. For a view of the whole session, the developer runs `/bill`, which reports what the subagents cost as a unit index per model and side, plus real tokens and dollars. The same command shows what Abo Fles saved compared with running every subagent on one model.